Spending $6 USD per attempt instead of $19 USD looks like a saving until the solve rate is counted: the $6 configuration solved about one repository task in five (19.5% and 21.1% over two runs), while the $19 configuration solved 77.4% in a single run. Both prices are list prices for Claude Fable 5.2 at `high` effort, its Messages API default, in Anthropic's internal benchmark. The difference between them was the output cap, the token limit on each agent turn: 16,384 versus 64,000. A single run at a 128,000-token cap reached 78.2%.